**Two questions about Claude model IDs on Bedrock, two listings**

"Which Claude models does Amazon Bedrock offer?" is answered with base model IDs, which Boto3 (Python) returns from `list_foundation_models(byProvider="anthropic")`. "Which IDs can I call from my region?" is answered with inference profile IDs, the prefixed form such as `us.anthropic.claude-sonnet-5-5`. The distinction matters because most AWS regions answer a request that uses an unprefixed base ID with an HTTP 400 error. To see the callable, prefixed IDs, run `aws bedrock list-inference-profiles --region us-west-2` in the AWS CLI, with your own region in place of `us-west-2`.